Two cautions can attach to a recommended supplier bid. If the supplier's status is `not_confirmed_approved`, the recommendation is allowed only with requalification spelled out as a condition, and if some supplier is absent from the comparison, a note next to the recommendation says so. The reasoning behind it covers single-source exposure, approval status, exceptions to clauses, how the lead time fits the buyer's first article date, the first-order total and the price at every quantity break. These requirements come from the supplier-quote-request skill in Claude for Manufacturing.